A successful plugin upload and a finished content scan are separate events in a Claude Enterprise organization. With content scanning on, the Plugins API returns from `POST /v1/organizations/plugins` before the scanner has reached a conclusion, and the verdict follows asynchronously. A script that reads `null` in `assessment` should therefore not treat it as a pass or a failure. The field that signals this state is `content_scan.status`, whose value is `processing` in the create response:

```json
"content_scan": { "status": "processing", "assessment": null, "reason": null }
```